**Q: What made the judge mark an answer wrong in the Claude Cookbook RAG evaluation?**

Two kinds of error did it. In the recorded run of the Claude Cookbook guide "Retrieval augmented generation" (July 2, 2024), Claude 3.5 Sonnet served as the judge, comparing answers from Claude 3 Haiku with reference answers. It ruled an answer incorrect when a critical piece of the reference was missing or when the answer directly contradicted the reference.

A question about where to view rate limits showed a contradiction: the generated answer said "Plans and Billing section" while the reference said "Rate Limits tab". An answer on chain-of-thought prompting showed an omission, because it covered latency but skipped whether the task needs in-depth thinking.